The `from={size}` query in `GET /v1/compliance/transparency_log/consistency?from={size}` names the tree size of an earlier checkpoint that you hold from the Access Transparency transparency log (beta). A checkpoint is a signed statement committing to all entries so far. The Compliance API replies with a proof that runs from that size to the latest published checkpoint, and never to any other. Historical checkpoints are not served, so storing the ones you receive is your responsibility.